The memory_distill `work_request.md` prompt in Anthropic's claude-cookbooks repository splits the work of distilling transcripts into memory between two predefined agents on Claude Managed Agents. The analyzer agent handles a single transcript: it reads that transcript and adds what it learned to memory. The organizer agent acts afterward, tidying the whole memory once the analyzers are done. The prompt describes them with placeholder names:

```
You have two predefined agents. "{analyzer_name}" reads one transcript and adds what it learned to memory. "{organizer_name}" tidies the whole memory once the analyzers are done.
```